**Q: A teammate told me the Qt5 libraries for the Zoom Video SDK on Linux actually come in the SDK's samples folder, and that I have to copy them over myself. Is that right?**

Your teammate is right. According to the Qt5 dependencies guide in the partner-built Zoom plugin (Anthropic's knowledge-work-plugins repository), the bundled Qt5 libraries are in the SDK samples, and the second setup step copies them into the SDK library directory. Run this from the extracted `zoom-video-sdk-linux_x86_64` directory:

```bash
cp -r samples/qt_libs/Qt/lib/* lib/zoom_video_sdk/
```

The destination, `lib/zoom_video_sdk/`, is also where the guide has you create symlinks and is the directory added to `LD_LIBRARY_PATH`. Use these copies rather than system Qt5, which the guide says not to install.